Exiting as soon as a response contains no tool calls would drop a background call's result. With async tools on the Claude Messages API, `claude-opus-5-6` (the model in Anthropic's Python tutorial) may report that the work is under way and finish its turn before the slow tool is done. The loop therefore waits for a finished call and sends its late result:

```python
if not calls:
    add_response(response.content)
    late_results = take_finished(MAX_IDLE_SECONDS)
    if not late_results:
        return
    add_results(late_results)
    continue
```

`take_finished` collects finished calls' results, and the two `add_` helpers store history. The model's other option, also handled by the loop, is the `wait` tool.